One price column was filled in for all rows of a comparison sheet at a commercial greenhouse, which wants an agent to plan weekly planting over extended sessions. The rows cover running it on Amazon Bedrock and hosting it themselves, and the developer pasted Anthropic's published rates into both.

The product is Claude Managed Agents, billed on tokens and session runtime, and both rows need a different source for their prices. On Amazon Bedrock, AWS bills Claude Managed Agents usage. Anthropic's published Managed Agents rates, such as $0.08 USD per session-hour of runtime, don't apply there. For self-hosted Claude Managed Agents, pricing comes from your Anthropic account team.

The developer should clear both cells, base the Bedrock row on what AWS bills, and contact the greenhouse's Anthropic account team to fill in the self-hosted row.